**Q: I'm brand new to writing Claude Code commands and I'd like a tiny sanity check that inline bash works at all. Is there a simple example I can copy?**

Yes. The command-development skill in the plugin-dev plugin has one in its testing-strategies reference. It writes a sample command whose `allowed-tools` frontmatter field permits `echo` and `date`, and whose body calls both inline:

```bash
cat > .claude/commands/test-bash.md << 'EOF'
---
description: Test bash execution
allowed-tools: Bash(echo:*), Bash(date:*)
---

Current date: !`date`
Test output: !`echo "Hello from bash"`

Analysis of output above...
EOF
```

Run `/test-bash` in Claude Code and verify three things: the date appears correctly, the echo output appears, and the debug logs show no errors.